An inventory database at a garden center chain records an ID for every Slack channel that Claude has been added to. When the call fails halfway, a separate lookup script hunts for the missing ID.

With the Claude Tag API, a beta restricted to Claude Enterprise organizations, the error response already carries it. A setup request sets the channel up and then applies settings, and a channel setup error means that only the first step succeeded. The new channel's ID is in `error.details.slack_channel_id`:

```json
"details": {
  "error_code": "slack_channel_set_up_settings_refused",
  "slack_channel_id": "slch_011CZkZmRt4vNq8sHbYw2KdX"
}
```

The database shouldn't trust the ID after `slack_channel_set_up_settings_conflict`, which has status `409`. There, another change overlapped the request and might have removed or replaced the channel. The job sends the setup request again if the channel is still needed.